`paragraphStyles` in the `docx` JavaScript library can override Word's built-in styles when an entry uses the exact built-in ID, such as "Title", "Heading1", "Heading2" or "Heading3". As the docx-js.md tutorial in Anthropic's Resume Generator demo shows, the `HeadingLevel` constants then pick up those styles: `HeadingLevel.TITLE` uses "Title", `HeadingLevel.HEADING_1` uses "Heading1" and `HeadingLevel.HEADING_2` uses "Heading2".

```javascript
// In styles.paragraphStyles
{ id: "Title", name: "Title", basedOn: "Normal",
  run: { size: 56, bold: true, color: "000000", font: "Arial" },
  paragraph: { spacing: { before: 240, after: 120 }, alignment: AlignmentType.CENTER } }

// In the document's children
new Paragraph({ heading: HeadingLevel.TITLE, children: [new TextRun("Document Title")] })
```